# The token response when signing in with Claude

Signing in with Claude is a Beta Service on Claude Platform that lets a person log in to an OAuth app with their Claude account. Endpoints, parameters and behavior can change during the beta. A sign-in ends with a token request to `https://auth.claude.com/v1/oauth/token`. This is the shape of the response, with placeholder tokens, when `openid email` was granted:

```json
{
  "access_token": "<access token>",
  "token_type": "Bearer",
  "expires_in": 3600,
  "scope": "openid email",
  "id_token": "<signed JWT>"
}
```

The `access_token` lasts 1 hour, which `expires_in` states as `3600` seconds, and `token_type` is `Bearer`. Sign-in has no use for this token, because the person's details travel in the ID token. The `scope` field lists the scopes that were granted.

Identity comes from `id_token` alone: no other field says who signed in. It is returned only if `scope` includes `openid`, so an app that omits that scope learns nothing about the person from the response.

Two more fields depend on the `offline_access` scope. A sign-in that included it also returns `refresh_token`, along with `refresh_token_expires_in`, the number of seconds that the refresh token has left. The example above has neither, since the second field is absent whenever the first is.

The ID token is a signed JSON Web Token (JWT), and the app must validate it before trusting any claim inside. Its issuer, `iss`, is `https://identity.anthropic.com/users`, and its audience, `aud`, is the app's client ID. It lives for a much shorter time than the access token: `exp` falls 10 minutes after `iat`. An ID token obtained later through a refresh carries fewer claims than one issued at sign-in.